**`environments.MemorySyncDeletionsLogOnly` and its string equivalent**

`environments.MemorySyncDeletionsLogOnly` in Go, written `"log_only"` in Python and TypeScript, is the audit mode for delete propagation on a self-hosted Claude Managed Agents (beta) `EnvironmentWorker`. Delete propagation removes from the memory store files that were deleted in the sandbox. The audit mode performs the same checks as `"enabled"` but only logs what it would delete, which lets an operator review the results before trusting real deletions.

```go
environments.EnvironmentWorkerOptions{
    Workdir:             "/workspace",
    MemorySyncDeletions: environments.MemorySyncDeletionsLogOnly,
}
```